A developer cleaning up resources on Claude Models on Google Cloud (Anthropic managed) can either archive or delete sessions, environments and vaults, since each of them has one IAM permission for archiving and another for deletion. Agents offer only the first choice. Deleting an agent is not possible, so no permission exists for it, and the available action is archiving, which `agents.archive` authorizes.